**Thinking titles and how to request them (Claude API, beta)**

Thinking titles show what Claude is working on while it thinks. They are in beta and are requested in place of summaries by setting `display` to `"titles"`, as in this fragment:

```json
{"thinking": {"display": "titles"}}
```

Only streaming requests receive titles, and some thinking blocks come without one. A different beta feature, the estimated token count, can be streamed to show progress during thinking.